**Choosing a trigger for a task whose runs open project threads**

Some Claude Code cloud scheduled tasks open a new project thread on every run. Two of the three trigger types suit them: a schedule, which runs the task at set times, and an API call, which runs it when its endpoint receives a POST with the task's bearer token. Repository events will not start a task of this kind, so the type to avoid is the GitHub trigger. Cloud scheduled tasks in Claude Code are in research preview.